**Constructing `AnthropicBedrock` for `us-west-2` in Python and TypeScript**

`AnthropicBedrock` is the client class for Claude on Amazon Bedrock (`bedrock-runtime`) in both SDKs. Python imports it from `anthropic`, and TypeScript imports it from `@anthropic-ai/bedrock-sdk`:

```python
from anthropic import AnthropicBedrock

client = AnthropicBedrock(aws_region="us-west-2")
```

```typescript
import AnthropicBedrock from "@anthropic-ai/bedrock-sdk";

const client = new AnthropicBedrock({ awsRegion: "us-west-2" });
```

Passing `us.anthropic.claude-opus-4-6-v1` as `model` to `client.messages.create` then reaches Claude Opus 4.6 on the US regional endpoint (CRIS). Models numbered 4.6 or lower can return a 400 on the latest SDK's default API version, `2026-10-21`, so the SDK stays pinned to an earlier major version.